**Does the MCP spec force me to build a file-picker for resources?**

*Someone on my team insists our app won't be compliant without one.*

Your teammate is mistaken. In the Model Context Protocol, resources are read-only data sources, such as file contents or database schemas, that a server exposes as context. They are application-driven, which means your AI application decides how to retrieve them, how to process them and how to present them.

No particular UI pattern for discovering resources is mandated by the protocol. A picker is one legitimate design, and so are suggestions based on the current conversation or an integration with a file browser you already have. Choose whichever interface suits your application's needs.